**`AbortError` from `query()` in the TypeScript Agent SDK**

`AbortError` is what the `for await` loop over `query()` throws in the TypeScript Claude Agent SDK when the query was aborted. It carries one of two messages, and either means the same thing:

```text
Operation aborted
Claude Code process aborted by user
```

There are two causes to check. Your code may have called `abort()` on the `AbortController` passed as the `abortController` option; if that was unintended, find where the call happens. Or the async generator that supplies the prompt may have thrown.